**Questions and answers about the Intapp Celeste connector for Claude**

*What can someone do with records through this connector?*
From Claude, a user of the Intapp Celeste connector can search for records, create them and update them across the Intapp Celeste portfolio. The connector's Claude Marketplace listing calls the retrieval involved "secure, compliant retrieval".

*What is the connector for, according to its listing?*
The listing says that it is meant to take the Intapp Celeste workflows users rely on and make them available for integration into Claude projects. It also claims that this comes with the governance that the users' clients demand.

*How many tools does it provide?*
There are 17 tools, which are the named operations that the connector supplies to Claude. Ten of them share the prefix `dc_`, and seven do not.

*Which tools carry the `dc_` prefix?*
In the order of the listing, they are `dc_list_objects`, `dc_list_fields`, `dc_find_records`, `dc_entry`, `dc_lookup`, `dc_aggregate`, `dc_check_duplicates`, `dc_create_record`, `dc_update_record` and `dc_query`.

*What else is in the tool list?*
After the `dc_` tools, the Intapp Celeste listing names `search_companies`, `get_company_by_intapp_id`, `search`, `get_contents`, `find_similar`, `answer` and `research`.

*Is there a tool named for deleting records?*
None of the 17 tool names refers to deletion, and the record actions that the listing names are search, create and update.